The cache read price of Claude Mythos 5 is $1 / MTok (per million tokens), or 10% of its $10 base input price. Other Claude models use other percentages. Claude Mythos 5.1, Claude Mythos 5.2, Claude Fable 5.1 and Claude Fable 5.2 bill prompt cache reads at 2.5% of base input. Claude Opus 5.5, Claude Opus 5.6, Claude Sonnet 5.5 and Claude Sonnet 5.6 bill them at 5%. Claude Mythos 5 requires organization verification.